**Grayed-out plugin parts in Claude chat**

When part of a plugin looks grayed out in Claude chat, the cause can be that the part does not run there. Two component types behave this way, hooks and sub-agents, and using them requires Claude Cowork or Claude Code. The same plugin still has working parts in chat, because its skills and commands function across all three surfaces: chat, Cowork, and Claude Code.